# Design note: showing which memory changes an agent made

**Goal.** An internal dashboard displays the changes that agents make to a memory store, grouped by session. The team develops against the Claude API and runs the dashboard on Claude Platform on AWS.

**Endpoint.** The data comes from the beta List Memory Versions endpoint. On the Claude API it is a GET request to `https://api.anthropic.com/v1/memory_stores/{memory_store_id}/memory_versions`, where the path parameter is the store's `memstore_...` ID. The dashboard keeps one such ID per view.

**Recognizing agent writes.** Every version has a `created_by` field for the author of the change, which is `null` if the author wasn't recorded. A version that an agent wrote during a session has this shape:

```json
{"session_id": "sesn_011CZkZAtmR3yMPDzynEDxu7", "type": "session_actor"}
```

The dashboard groups rows by that `sesn_...` value. One limit shapes the column label: the version does not record the API key that created the session, so `created_by` shows who made the change and not who is ultimately responsible for it. The column is therefore titled "Written by session", and retrieving the session gives more provenance.

**Drilling into one session.** The `session_id` query parameter returns only the versions written by that session.

**Production authentication.** On Claude Platform on AWS, the request is signed with AWS SigV4 using an access key ID, a secret access key and a session token:

```bash
curl "https://aws-external-anthropic.$AWS_REGION.api.aws/v1/memory_stores/$MEMORY_STORE_ID/memory_versions?session_id=$SESSION_ID" \
    -H 'anthropic-version: 2026-10-21' \
    -H 'anthropic-beta: agent-memory-2026-07-22' \
    --aws-sigv4 "aws:amz:$AWS_REGION:aws-external-anthropic" \
    --user "$AWS_ACCESS_KEY_ID:$AWS_SECRET_ACCESS_KEY" \
    -H "x-amz-security-token: $AWS_SESSION_TOKEN" \
    -H "anthropic-workspace-id: $ANTHROPIC_AWS_WORKSPACE_ID"
```

The key pair goes in curl's `--user` option, and the session token goes in the `x-amz-security-token` header.